A cardiology fellow is drafting her first trial protocol and is stuck on the opening paragraph. She knows what she wants to test but not how to explain why it needs testing.

The `FDA-Clinical-Protocol-Template.md` asset of the clinical-trial-protocol skill, in Anthropic's anthropics/healthcare repository, handles this in Section 2.1 Study Rationale. The template is a suggested format for NIH-funded Phase 2 and 3 trials run under an FDA Investigational New Drug (IND) or Investigational Device Exemption (IDE) application. Section 2.1 asks for two things: the problem or question, and the reason for conducting the clinical trial.

To state the problem, she can describe the population, the disease, the current standard of care if one exists, and the limitations of knowledge or available therapy. She then deletes the italic instructions and writes her own text where `<Insert text>` appears.